**I always submit plugins through the form in the Claude Console. Is that still the way, and what about the one I already sent there?**

That form is no longer supported for plugin submissions to Anthropic's directory. Submissions now go through the developer portal at claude.ai/directory/manage. To move the one you already sent, open **Plugin submissions** in the Claude Console and look for a **Withdraw** button on it. If the button is there:

1. Select **Withdraw**.
2. Submit the plugin again at claude.ai/directory/manage from a claude.ai account.

If the submission has no **Withdraw** button, the route is different: email `directory@anthropic.com` to have it moved, after deleting any portal draft for the same repository and folder.